**Review of a draft Claude Enterprise rollout plan**

The draft, written for a large organization, proposed three things. Review comments follow each one.

> "Enable Claude Code and Claude Cowork for all staff at launch."

Change this. Opening both high-intensity surfaces to everyone on day one is the quickest route to unexpected consumption. Decide who gets which surface before tuning token-level limits, and release Claude Code and Cowork in waves, beginning with the teams most likely to use them productively.

> "IT will configure access and budgets for each employee by hand."

Use role-based access controls (RBAC) instead. RBAC groups users so that access to Claude surfaces and consumption budgets is managed for the group as a unit, and it scales best in larger organizations. The groups can be synced from the identity provider or created manually.

> "Department heads will be made Admins so they can watch usage."

That grants more than the job requires. Create a custom role holding Analytics (Can view), add Billing (Can view) if they need the Usage page, and assign it to a small usage reviewers group. Their role must be set to Custom for these admin permissions to apply. Analytics view access shows the entire organization, so for a team-only view, allow them to run smart reports scoped to their groups.

**Missing from the draft.** Access control is one of five levers for token consumption. The plan should also cover spend caps, user education, matching model and effort level to the task, and measuring what the spend produces.